**Q: I like the MongoDB retrieval code in the Claude Cookbook's Claude Managed Agents example, but I'm building a research assistant, nothing to do with fraud. Is any of it reusable?**

All four Python builders are generic shapes that return plain MongoDB aggregation pipelines, and each has one thing to change:

- **Vector search:** embed your text with any model and point `build_vector_pipeline` at your field.
- **Full-text search:** set the searchable paths that `build_lexical_pipeline` uses.
- **Hybrid search:** tune the `$rankFusion` input weights (MongoDB 8.0+) in `build_rank_fusion_pipeline` to bias semantic versus lexical. Each input has weight 1 until you add `"combination": {"weights": {"vector": w, "lexical": w}}`.
- **Graph traversal:** change `connectFromField` and `connectToField` in `build_graph_pipeline` to your relationship, such as citations, org charts or supply chains.

For a research assistant, citations are the natural graph link.